**Letting users bring back conversations made under the admin console**

After an administrator moves Claude Desktop devices off the Enterprise Admin Console, conversations from the console period are kept on each device, yet the app's history under the profile doesn't show them. Users can import them if the administrator allows it. The permission is granted in the managed profile that now configures the device (the macOS configuration profile, Windows registry policy, or Linux managed settings file): include `claudeAiImport` there and give `enabled` the value `true`.